**Q: Typo in my Claude deployment name in Microsoft Foundry. Where's the rename button?**

There is no rename: a Foundry deployment keeps the name it received at creation. What you can do is deploy the same Claude model again under the correct name, because Foundry allows multiple deployments of one model as long as their names differ. Then update your code, since the deployment name is the value that your requests pass in the `model` parameter.

Deploying one model several times is also useful on purpose. Differently named deployments let you manage separate configurations or separate rate limits for the same Claude model. The name defaults to the model ID, such as `claude-opus-5-6`, so proofread any custom name before you select **Deploy**.